Claude Enterprise per-seat activation credits, the $1,000 usage credits that Anthropic announced on June 2, 2026 for eligible new users on usage-based Claude Enterprise plans, had a limited scope. They paid only for the Claude Code and Claude Cowork usage of the user who received them. In billing order, the credits came first: they were used before metered billing.